A request that includes web search, web fetch, code execution or tool search is accepted by Claude's Messages API, yet counting its tokens in advance fails with an `invalid_request_error`. These four are server tools, and `messages/count_tokens`, the token counting endpoint of the Claude API, rejects all server tools apart from the advisor tool. Requests whose tools are client tools or the advisor tool can be counted.